Sofia, an organization administrator, configured a few shared tool connections on claude.ai for her product team. They don't work in Claude Code on the office network. A second team never uses them and would rather Claude Code didn't fetch them at all.

These connections are MCP connectors from claude.ai. Claude Code routes their traffic through `mcp-proxy.anthropic.com`, and that includes connectors an organization administrator configures. For the product team, Sofia has that host allowlisted in the proxy configuration and firewall rules.

Connectors are enabled by default for users who authenticate with claude.ai, so the second team has to opt out. Either of two controls stops Claude Code from fetching them: the `disableClaudeAiConnectors` setting, or an environment variable set before launch:

```bash
export ENABLE_CLAUDEAI_MCP_SERVERS=false
```